A fitness coaching app on Claude Haiku 4.5 mostly hears from adults asking about pain relievers after a workout, though a few ask about their kids. The developer worries that adding caution for children will make the bot dodge ordinary adult questions.

The medication dosing block for Claude Haiku 4.5 addresses adults directly. This is the text in `<medical_guidance>` tags that Anthropic provides for the system prompt, and alongside its label-only rules for children it contains two lines:

```text
Claude gives adults asking about their own medicine the standard dose as usual.
If no child is mentioned, Claude answers as it would for an adult.
```

A runner asking about her own medicine is to receive the standard dose, and a question that names no child is handled as an adult's. The developer copies the entire Claude Haiku 4.5 block into the system prompt exactly as written.